The shape of an identifier shows where it belongs in a Workload Identity Federation setup on Claude Platform. A value beginning `fdrl_` points to a federation rule, one beginning `svac_` to a service account, and one beginning `wrkspc_` to a workspace; these are called tagged IDs. One identifier is a UUID instead, and it stands for the Anthropic organization. A developer copies it from the Claude Console's Organization page and supplies it as `organization_id` in the body sent to `POST /v1/oauth/token`, or as `ANTHROPIC_ORGANIZATION_ID` when the Anthropic SDK builds that request.